One tool call equals one request against a daily API quota. That is how usage is counted when Claude researches prediction market trades through the Polywhaler plugin. The quota belongs to the user's Polywhaler account, and the account has to be on the Quant plan, which the plugin's listing in the Claude marketplace states as a requirement.